UpdateSession's `budget` field, in the Claude Managed Agents beta, changes a session's existing cost cap in either direction. The amount is expressed in cents, so "500" means $5. A request to `POST /v1/sessions/{session_id}` may set a higher cap or a lower one, under one rule: the new value must exceed the list cost that the session has consumed so far. A value equal to the consumed cost does not qualify. This works only on sessions created with a budget, since one can never be added later.